**Q: Can the platform question wait until we implement? I'd like to rank Claude cost levers first and check where we deploy afterward.**

Settle it during scoping, before any ranking. Feature availability varies by platform, and a cost lever is an option only if your platform offers the feature behind it. Ranking first risks a plan built on levers you can't use.

Establish which of these your code targets:

- the first-party Anthropic API
- Claude Platform on AWS
- Claude Models on Google Cloud (Anthropic managed)
- Bedrock
- Vertex
- Foundry

Take the answer from the request or the repository if they show it, and ask the developer if they don't.